Samir often codes on long train rides where the connection drops out. Before adding a web best-practices tool to his coding agent, he wants to know whether its lookups depend on an outside service, and whether he can switch off usage reporting.

The Claude marketplace listing for the Modern Web Guidance plugin addresses both points. According to the listing, the plugin runs entirely offline with no external API calls. The listing also mentions anonymous telemetry, meaning usage data not tied to an identity, and says it can be disabled with this setting:

```
DISABLE_TELEMETRY=1
```

The offline claim concerns the plugin, which finds guides with its own offline search model. Samir sets `DISABLE_TELEMETRY=1` to turn the plugin's telemetry off.